Fatima runs developer experience at a mid-size company. She has a shared drive full of internal guidance and wants to know which parts are worth teaching to Claude Code so that it uses them at the right moment.

Claude Code skills, which are folders of instructions that Claude discovers and loads when a request matches, work best for specialized knowledge tied to specific tasks. Good candidates include the code review standards a team follows, preferred commit message formats, an organization's brand guidelines, documentation templates for particular types of docs, and debugging checklists for particular frameworks. Fatima sorts the drive with that test in mind. Each piece of guidance that applies to one kind of task becomes its own skill, written in a `SKILL.md` file with a name and description.